Which machine does what? A print shop's job-prep agent both queries the shop's paper stock through a home-written function and rewrites files with shell commands. Under the Claude Agent SDK the built-in file and shell tools ran in the shop's process against its own filesystem, right beside the stock function.

Claude Managed Agents (beta) separates the two. Adding `{"type": "agent_toolset_20260401"}` to the agent's `tools` runs those same built-in tools inside the session sandbox, where they work against `/workspace`. A custom tool, declared as `{"type": "custom", ...}`, keeps executing in the shop's process, triggered when the client reads an `agent.custom_tool_use` event.

So the stock function stays where it is. The job files that the built-in tools must touch have to reach the session, by uploading or mounting them as session resources.